**Near-miss review: an acceptance that was paused at the last click**

*This is a fictional scenario for teams that offer zero data retention (ZDR) to their own customers, called end customers, on Claude Platform.*

**Background.** A platform offered ZDR from two linked organizations. Organization A created the platform's user profiles and had finished separating eligible traffic from other traffic. Organization B had not started.

**What happened.** An engineer needed Anthropic's eligibility list, which a company receives only after it accepts the Platform Zero Data Retention terms. He asked an admin of organization A to accept. That was the right person, since the terms are accepted by an admin of the organization that creates the user profiles. She opened the Verification Portal, found the terms under **Programs**, and asked about organization B before going further.

**Why the pause mattered.** Accepting in one linked organization can turn on ZDR in the others. Organization B still mixed its traffic, so an acceptance in A could have given ZDR to B's end customers who weren't eligible.

**A second finding.** The team then discovered that the company had accepted ZDR terms at an earlier time. A platform in that position might not need the Platform Zero Data Retention terms at all, and neither might one that has only non-promptable offerings. Both cases call for a conversation with the Anthropic account team before continuing.

**Actions.**

- Ask the account team whether the terms are needed, given the earlier acceptance.
- Finish separating traffic in organization B before accepting anywhere.
- List every organization that offers ZDR and note whether it is linked. Organizations without a link each require their own acceptance.